Claude Desktop v1.37937.0, released on 2026-08-25, widened the set of Office files the app accepts. Legacy Word documents with the .doc extension began to open the same way as .docx files. Excel spreadsheets in both the .xlsx and .xls formats, which the app had refused until then, began to attach as text. The change was listed among the release's General notes.